After restricting which outside hosts her recipe-planning agent may reach, a developer finds that no session will start. Every attempt returns a 400 error, though the agent definition, which connects to a grocery catalog's tool server, is unchanged.

The cause is a host check in Claude Managed Agents (beta). When an environment uses `limited` networking, session creation compares the host of each Model Context Protocol (MCP) server declared on the agent against the environment's `allowed_hosts`. A host missing from that list makes creation fail with a 400.

She has two fixes. Adding the catalog server's host to `allowed_hosts` lets it pass the check. Alternatively, setting `allow_mcp_servers` to `true` in the environment's networking switches the check off. Java spells these fields `allowedHosts` and `allowMcpServers`, PHP uses `allowedHosts` and `allowMCPServers`, C# uses `AllowedHosts` and `AllowMcpServers`, and Go uses `AllowedHosts` and `AllowMCPServers`.